**Fixing a character's name across a novel's chapters**

A writing app stores each manuscript as chapter files, and an author wants a misspelled character name corrected everywhere, with a summary of changes. The five file tools in the Claude Managed Agents (beta) toolset cover each step:

- `glob` does fast file matching by glob pattern, to locate the chapters.
- `grep` searches text with regex patterns, to find the misspellings.
- `read` reads a file from the sandbox filesystem, to check context.
- `edit` performs string replacement in a file, to correct the name.
- `write` writes a file to the sandbox filesystem, to save the summary.

All five are enabled by default when the agent's `tools` list includes `{"type": "agent_toolset_20260401"}`, and Claude uses them autonomously within a session.